**From a new case to the messages behind it**

Your polling job has just picked up a Safety Case, a review from Anthropic that your team has 7 calendar days to investigate and answer. The next step is to see which messages were flagged and what they said. With the Safety Cases API, which is in beta and belongs to the Compliance API, you read those messages one at a time. The case lists them in its `transcripts` field, and the value you send to fetch each one is its `item_id`.